Wen runs a coding agent on Claude for a robotics lab and has never changed any setting for when long conversations are summarized. Seeing that a summary step occurred, Wen wants to know how big the conversation was at that moment.

In the Claude beta Messages API, this step is called compaction, and it shows up as a `compaction` entry in `usage.iterations`. The default trigger is an input-token trigger of 150,000 tokens unless configured otherwise. When an input-token trigger is in effect, each `compaction` entry closes a context that had reached at least that threshold.

The threshold is a floor and not an exact size, because the context can exceed it by the final iteration's output and tool results. With default settings, Wen can conclude that the closed context held 150,000 tokens or more. The entry's own counts cover only the summarizing request.